The review tool at a bike-repair booking assistant downloads each of Anthropic's investigation requests once, caches it, and shows that copy from then on. Reviewers complain that every request looks unanswered, including those that they answered last week.

The cache is hiding the signal. In Enterprise Frontier Safeguards (beta), each request is a Safety Case, stored as a JSON file under `review-cases/` in an Amazon S3 Case bucket. After Anthropic reads a valid response file from `review-responses/`, it rewrites that same Safety Case file, and `status.type` becomes `closed`.

So the tool has to fetch the Safety Case file again instead of trusting its first copy. Anthropic reads responses on a schedule, so the rewrite can take a day to appear. In a Google Cloud Storage bucket set up with the Claude Console's Terraform file, both paths begin with a folder named after the Anthropic organization ID.